**What can I actually send to the Claude API's Update User Profile endpoint? Anything required?**

In `POST /v1/user_profiles/{user_profile_id}`, the path identifies the profile by its `uprof_...` ID, and all four body parameters are optional:

- `access_type` replaces the stored access type.
- `external_user_details` holds details about the entity as your platform states them, and each field sent replaces the stored value. It isn't accepted under the legacy `user-profiles-2026-03-24` and `user-profiles-2026-08-18` beta headers.
- `metadata` holds key-value pairs that are merged into the stored metadata.
- `name` replaces the stored name.

The endpoint also lists two optional headers, `anthropic-version` and `anthropic-workspace-id`, both strings. Fields you omit from the body keep their current values.